A marathon registration site fetches the published list of signing keys and always verifies login tokens with whichever key comes first. Signature checks fail, and a log line shows an RSA key being applied to an elliptic curve signature.

Position in the list is the wrong guide. For signing in with Claude, a Beta Service on Claude Platform, the key set lives at the discovery document's `jwks_uri`, `https://identity.anthropic.com/users/jwks.json`. It holds two kinds of key: P-256 elliptic curve keys for ES256 and RSA keys for RS256. Each key has a `kid` and an `alg`.

The ID token's header carries the `kid` and `alg` of the key that signed it. The site should read those two header values, find the key with the same pair, and verify with it. It should also accept only the algorithm its app is set to, except during a switch.